Tomasz is designing a database table to store which employees took which Claude courses, and he needs the column list before the first import. The data comes from the Claude API's List Academy Enrollments endpoint, `GET /v1/organizations/academy/enrollments`.

Each Academy Enrollment object records one member's progress in one Claude Academy course and has nine fields. The `id` field identifies the enrollment, and `actor` identifies the member. The course appears as `course_id` and `course_title`. Progress is in `status`, and the timestamps are `created_at`, `updated_at` and `badge_issued_at`. The `type` field is always `"academy_enrollment"`. His columns for `badge_issued_at` and `course_title` must allow null, while `actor` and `status` arrive as nested objects.

Access requires an Admin API key with the `read:academy` scope in a Claude Enterprise organization. Claude Platform (Claude Console) organizations and organizations with HIPAA readiness enabled cannot call the endpoint.